**After attaching a Bundle with the Claude Tag API, I waited for an "updated" event in the Activity Feed, and it never arrived. Did I miss it?**

No. Attaching a Bundle through the Claude Tag API (beta, Claude Enterprise organizations only) records a single event, `ccr_agent_proxy_profile_bound`. Watch for that one.

"Proxy profile" is the feed's name for a Bundle, and three events carry it. `ccr_agent_proxy_profile_bound` marks an attachment, and `ccr_agent_proxy_profile_unbound` marks a detachment. `ccr_agent_proxy_profile_updated` is for edits to the Bundle itself, meaning its instructions, repositories, or plugins changed. All three depend on the Compliance API being on for your organization when the change is made.